**Change request: link the AWS account behind the recipe service**

**Requested change.** Link the production AWS account to our Anthropic organization in Anthropic's Verification Portal. The purpose is to send user profile IDs, so the link is made from the organization that creates our user profiles.

**Workload.** A website where home cooks receive weekly meal plans written with Claude. Sign-up costs nothing. Visitors tick dietary preferences on a form and have no way to write to the model.

**Account-use answer: Customer use.** The portal can ask what an AWS account or Google Cloud project is used for, and the deciding question is who uses the product.

| Property of the site | Effect on the answer |
|---|---|
| Used by people outside our business | Makes it **Customer use** |
| Free of charge | None; free products for outside users are still **Customer use** |
| Visitors can't prompt the model | None; **Customer use** still applies |

**Implementation steps**

1. Enter the 12-digit account ID and answer **Which kind of AWS account is this?**
2. Have the AWS admin run the setup exactly as the portal shows it, then click **I've granted access**.
3. Select **Customer use** if asked.
4. Click **Verify** and wait for the portal to say that the account is linked.
5. Work through any prompts that appear next, then click **Done**, which opens the account's page.

**Follow-up.** Because this link exists to send user profile IDs, tell our Anthropic account team which account we linked. The request stays open until that message is sent.

**Rollback.** We can't unlink the account ourselves. That needs the account team or Anthropic support.